Priya volunteers for a food bank and maintains its small TypeScript integration on weekends. She is rewriting the entry file and needs to know the first thing to create before any tools can be attached, and what information that step asks for. The project already uses v1 of `@modelcontextprotocol/sdk`, the MCP TypeScript SDK.

The first object is an instance of the `McpServer` class, the SDK's class for server initialization. The Node/TypeScript guide in Anthropic's mcp-builder skill shows it taking an object with two fields, a name and a version:

```typescript
import { McpServer } from "@modelcontextprotocol/sdk/server/mcp.js";

const server = new McpServer({
  name: "service-mcp-server",
  version: "1.0.0"
});
```

The name in the example follows the guide's `{service}-mcp-server` pattern, so Priya replaces `service` with the service she is integrating. The resulting `server` object is where she then calls `server.registerTool()`. For a new server, the v2 guide applies instead.